When a Claude Desktop user signs in to an organization managed with the Enterprise Admin Console, Anthropic can record the time, the sign-in method, the email address, the IP address, the user agent, and a location down to the city. Session secrets and the tokens that Anthropic issues to the app are saved only as hashes, not as their actual values. These details make up the sign-in records that Anthropic stores for sign-in attempts, browser sessions, and issued tokens.